**Where the token, domain and logging options are supplied**

Three inputs go into setting up the Zoom Meeting SDK in a React Native app: `jwtToken`, `domain` and logging options. The Zoom plugin for Claude (partner-built, in the anthropics/knowledge-work-plugins GitHub repository) recommends passing them in a call that runs a single time, after the tree has been wrapped in `ZoomSDKProvider` and before the app checks `isInitialized()`. That call is `initSDK`.